**Getting Claude into a Swift project that uses Foundation Models**

To make Claude available to Swift code built on Apple's Foundation Models framework, the project has to fetch a package, attach it to a target and import it. Fetching happens either through Xcode's **File ▸ Add Package Dependencies…** menu item with the repository URL, or with this entry in the `dependencies` array of `Package.swift`:

```swift
.package(url: "https://github.com/anthropics/ClaudeForFoundationModels.git", from: "0.1.0")
```

The name to add to the target's dependencies is `ClaudeForFoundationModels`, a beta package that needs the Xcode 27 beta and the OS 27 betas. Source files then need both imports:

```swift
import FoundationModels
import ClaudeForFoundationModels
```